At a firm that drafts long technical reports, an analyst sees that the model writing the most thorough answers scores worst, and that a few of its longest runs show up as failures with a stack trace in the log.

One item in `references/audit.md`, the checklist in the eval-audit-and-sweep skill from Anthropic's "Picking the Right Model" workshop (cwc-workshops repository), covers this case. The grader, the code or model that scores each output, should not truncate, time out or crash on the longest output a model might produce. The checklist names two separate harms. A grader that silently clips its input mis-scores answers that are long but correct. A grader that crashes is an infrastructure failure and should be recorded as one, not as a model failure. The analyst should try the grader on the longest plausible output and relabel the crashed runs as infrastructure errors.